Sofia's provisioning job, which changes Claude's Slack settings for a game studio, logs every failure as "request failed". She wants the log to separate problems whose names point to API keys, enablement or configuration.

The beta Claude Tag API defines a separate error-details object for each code, with the code in `error_code`. Five of them are:

- `api_key_scope_missing` in `BetaAPIKeyScopeMissingErrorDetails`
- `organization_level_scoped_api_key_required` in `BetaOrganizationLevelScopedAPIKeyRequiredErrorDetails`
- `claude_tag_credentials_not_enabled` in `BetaClaudeTagCredentialsNotEnabledErrorDetails`
- `claude_tag_writes_not_enabled` in `BetaClaudeTagWritesNotEnabledErrorDetails`
- `compliance_configuration_restricted` in `BetaComplianceConfigurationRestrictedErrorDetails`

Each of these objects has the same single-field shape:

```json
{"error_code": "claude_tag_writes_not_enabled"}
```

Sofia can compare `error_code` with these exact strings and write the matching one to the log, so a colleague reading it sees which error occurred.